A graduate student subtracted a placebo response rate from a drug's response rate and now wonders what link to attach to the difference. He also isn't sure whether a basic remark about trial phases needs a reference.

Neither needs one under the asset-comps writing style guide in Anthropic's anthropics/life-sciences repository. The guide lists three things not to cite. The first is general medical knowledge, and its example is "Phase 3 trials are larger than Phase 2". The second is the writer's own analytical interpretations. The third is mathematical calculations the writer performs from cited data.

For a calculation, the guide says to cite the inputs and leave the calculation itself uncited. The student therefore links the drug's rate and the placebo rate, and presents the difference as his own arithmetic.